**Q: A colleague told me that if our code connects to the same Zoom RTMS stream twice, the first connection gets dropped. Is that really how it behaves?**

Your colleague is right. Zoom RTMS allows only one connection per stream, and connecting a second time with the same stream ID kicks out the first connection. The RTMS connection reference in the partner-built Zoom Plugin for Claude lists this first among its critical gotchas.

Its fix is to track live connections in a map keyed by stream ID and to connect only when the stream has no entry yet:

```javascript
if (!activeConnections.has(streamId)) {
  connectToRTMS(serverUrl, streamId);
  activeConnections.set(streamId, ws);
}
```

Once the WebSocket is stored under `streamId`, a later attempt for the same stream fails the `!activeConnections.has(streamId)` check and leaves the existing connection alone.